Wrong decisions, not a bigger bill, are the complaint about a ski resort's booking-changes agent now that it runs on Claude Opus 5. Its prompt has grown over several models. One rule says to confirm each change, another says to apply it at once, and the model is told to reason inside a homemade scratchpad.

Stale text that no longer fits the model costs accuracy rather than money. In Anthropic's support-desk evaluation, each of these restored accuracy on Claude Opus 5 when removed:

- a retired thinking setting
- contradictory rules
- a hand-rolled scratchpad that conflicted with the model's own thinking

This differs from over-obeyed instructions such as "verify twice," which raise cost. The resort's developer should settle the conflicting rules, delete the scratchpad and check the request code for an outdated thinking setting. Running `/claude-api prompt-audit` in Claude Code reports such leftovers and proposes a diff.